To find out whether an MCP task's status actually changed after a cancellation, a client polls `tasks/get`. The extra check is needed because the server can reply as soon as it has recorded the request, while the worker may not have moved the task to a new state yet. Under SEP-2663 (Model Context Protocol Tasks Extension, created 2026-04-27, a Final proposal preserved as history rather than the current specification), that early reply is the `tasks/cancel` ack, and it carries no strong-consistency guarantee.